**Inspecting a running stream in the Anthropic TypeScript SDK**

While a `MessageStream` from `anthropic.messages.stream()` is running, code can look inside it in three places. The whole conversation is held in an array that can be mutated, named `.messages`. The `AbortController` behind the runner is available as `.controller`. The message still being assembled from stream events can be read in its present state, with `undefined` as the result when no message is being accumulated, through `.currentMessage`.

```ts
stream.on('text', () => {
  const partial = stream.currentMessage;
  if (partial !== undefined) {
    console.log(partial, stream.messages.length);
  }
});
```